The agentic loop for client-executed tools on the Claude API is driven by the application. It applies both to user-defined tools, whose schemas the developer writes, and to Anthropic-schema tools such as `bash`, whose schemas Anthropic publishes. Since the model can't run the application's code, every tool call is a round trip: the model asks, the application executes, the application reports back, and the model continues.